Some hosts do not yet read the typed-output field of an MCP (Model Context Protocol) tool result, according to the tool-design reference in Anthropic's `build-mcp-server` skill (`mcp-server-dev` plugin). For backward compatibility, that reference advises always returning the same data as text in `content` whenever a tool fills in `structuredContent`. This extra text block, produced in its example with `JSON.stringify(data)`, is what the reference calls the text fallback.

```typescript
content: [{ type: "text", text: JSON.stringify(data) }],  // backward compat
structuredContent: data,                                    // typed output
```